Admins on Claude Enterprise plans who want to handle connector requests and see their organization's connectors through an API have a beta option for both tasks. Anthropic announced it on December 9, 2026, in a Claude changelog entry marked Beta. HIPAA organizations are left out of this release. The capability is delivered as a set of connector endpoints in the Admin API.